**Where in the request do domain restrictions go?** Next to `model` and `messages`, or somewhere else? And do I paste full URLs?

They go on the tool object itself. Claude API server tools that access the web accept `allowed_domains` and `blocked_domains`, which control the domains Claude can reach:

```json
{
  "type": "web_search_20250305",
  "name": "web_search",
  "allowed_domains": ["example.com", "docs.python.org"]
}
```

Leave the HTTP/HTTPS scheme out of each entry, so write `example.com` and not `https://example.com`. You also have to choose between the two fields, because a single request may use `allowed_domains` or `blocked_domains` but not both.